**Finding the failing command in a Claude Code cloud setup script**

A setup script in a Claude Code cloud environment fails when it exits with a non-zero status, and the first debugging question is which command was responsible. Make this line the start of the script to find out:

```bash
set -x
```

Sometimes the culprit is a step that the session can do without. So that such a non-critical step doesn't fail the whole script, add `|| true` after it, as with this placeholder command:

```bash
./optional-step.sh || true
```